A script that needs to know the newest release of the `ant` CLI or of an Anthropic client SDK for the Claude API can read it as JSON. Version numbers such as `1.25.0` for the TypeScript SDK, `2.27.0` for the Go SDK, and `0.5.0` for the beta Rust SDK are published this way. The address is `https://platform.claude.com/docs/sdk-versions.json`.